During a pilot, Kwame's client sends him a screenshot. Claude is asking her to allow the website of his invoicing product, and it warns that Anthropic hasn't reviewed the connector or the websites. She asks whether this stops her from continuing.

It doesn't. Kwame's MCP App shows the invoicing page as an embedded site, a website loaded in an `<iframe>` inside the app's view. The client added the connector by URL, so it is a custom connector. Claude's request to allow a custom connector's origins can carry this warning, and the user can still allow them. The request appears where embedded sites are available for custom connectors, which is a limited set of organizations and not every conversation.

Under a Verified listing in the Connectors Directory that allows the origins, users get no such warning.